**Claude Code quit at launch when I passed `--advisor`, but my teammate with the same model in her settings just has no advisor. Why the difference?**

If your organization's `availableModels` allowlist blocks the advisor model you both chose, that explains it, because Claude Code reacts according to where the model was set. A blocked model in the `advisorModel` setting disables the advisor for that session, which is your teammate's case. A blocked model passed through the `--advisor` flag makes Claude Code exit with an error at launch, which is yours.

Background sessions are the exception for the flag. There, Claude Code starts the session without the advisor and doesn't exit.